Length shows up twice among the ways that prompting Claude Opus 5 differs from prompting prior Opus models: once as response length and verbosity, and once as written deliverable length. The remaining four differences are self-correction, subagent control, user-facing progress updates, and task scope and over-verification. For a developer bringing a prompt over from an earlier Opus model, Anthropic's guide to these six areas is "Prompting Claude Opus 5."